Terminal-Bench 3 is a public benchmark of 74 tasks for terminal agents. Anthropic's runs on August 27 to 28, 2026 used Claude Managed Agents with the built-in tools replaced by two custom ones, a shell and a file editor, which the harness ran inside each task's own container. General internet access was off. Containers could reach an internal package mirror, a short list of download sites that included GitHub and the Python Package Index, and a few sites specific to some tasks. Eight tasks had no network whatsoever.